**`$.env.get` in the Claude Code `diff` mod**

`$.env.get` is the call through which the Claude Code `diff` mod reads environment variables. A mod is a plugin whose behaviour lives in a hooks module, and `diff` is the one that provides the `/diff` pane of uncommitted changes. It asks `$.env.get` for three variables: `CLAUDE_CODE_DISABLE_FILE_CHECKPOINTING`, `CLAUDE_CODE_SESSION_KIND` and `HOME`. The `$` in the call's name is the first argument of the mod's hook functions, which have the form `($, e, next)`.